Reversia co-founder Anatole Rozan described the aim of his company's Shopify translation platform in Anthropic's case study: "The goal is that after six months on Reversia, the AI translates as if it were an internal team member who knows your brand inside out." He credited the model for this, saying, "Claude's ability to reason about context, not just words, is what makes that possible." Reversia's primary translation model at that time was Claude Sonnet 4.6.